**How many days do we get to restore something we deleted by API?**

*Most systems I've run keep deleted items for a grace period. What's the window for the Claude Compliance API?*

There is none. The Compliance API for Claude Enterprise offers delete endpoints for chats, files, project documents, and entire projects, and every delete that succeeds is permanent, with no recovery window. Plan for the opposite surprise as well: permanent does not mean exhaustive, since related content can survive the call. For example, deleting a chat leaves the code artifacts that Claude created in it, and those are removed with Delete code artifact. All four delete endpoints need the `delete:compliance_user_data` scope on the Compliance Access Key.